`iss`, `sub` and `aud` are the three claims to check in a decoded JWT-SVID, the signed SPIFFE token exchanged in Workload Identity Federation with Anthropic. The `iss` value should equal the OIDC Discovery Provider URL registered as the federation issuer. The `sub` value should be the workload's SPIFFE ID, a URI of the form `spiffe://<trust-domain>/<path>`. The `aud` claim should contain `https://api.anthropic.com`.